Paying a premium price for quicker generation is a trade that Claude Platform offers per request. Consider a coding assistant built on Claude Fable 5.2 that writes long files while a user waits: raising output tokens per second by as much as 2.5x over standard speed shortens the writing. The developer has to ask for it, by adding `speed: "fast"` to the Messages API request for a supported model. The name of this opt-in feature is fast mode.